Slint AI Plugins is a plugin offered in the Claude marketplace on claude.com. Its listing describes it in one line: "Enhances Claude's ability to work with, debug, and build Slint GUI applications". GUI stands for graphical user interface, so the plugin is aimed at applications whose interface is made with Slint. The three activities named in that description are working with such applications, debugging them and building them.